An operations engineer's document-review agent dies partway through its job: after a second batch of large files, the API rejects the request as too large. He wonders whether the loop is broken.

The likelier cause is the context window, the cap on tokens per request. The Claude Cookbook context engineering notebook (March 20, 2026) marked 200,000 tokens as the point where earlier models cap out and hard-stop a run. A 1M-token window, which Claude Sonnet 4.6 and Claude Opus 4.6 provide, lets the same run carry on past 200K; the notebook's baseline agent reached 335,279 tokens and finished.

To end gracefully on an overflow, the notebook's Python loop catches the rejection:

```python
try:
    response = client.messages.create(**kwargs)
except anthropic.BadRequestError as e:
    # Context window exceeded (or similar input-too-large error)
    hit_limit = True
```

He can then compare his run's size at failure against the 200,000-token line.